**Q: Is cost predictable as I move around a Claude model × effort table, or must every cell be priced separately?**

It is predictable in one direction only. Along a row, where the model tier stays fixed, cost rose with effort in every row of both measured programs behind the staircase-walk method. You can expect low effort to be a tier's cheapest cell.

Between rows there is no such clean ordering. The measured cost bands of different tiers can overlap, so a higher tier is not automatically more expensive than a lower one at every setting, partly because stronger models tend to spend fewer tokens per task. Comparisons across tiers need measurement on your own eval.